Hana, a product designer who prototypes in the "Code" tab of Claude Desktop, wants to switch Claude models. A colleague sent her notes about launch options and shell config files, but she never opens a terminal and wonders whether any of it is meant for her.

For her setup, the right tool is Claude Code's `/model` command. It works in both Claude Desktop and the terminal: she types `/model` in the session, chooses from the interactive menu, and the new model applies immediately.

Her colleague's two methods apply to terminal sessions. The `--model` flag, as in `claude --model claude-sonnet-5-5`, selects a model for one terminal session. The `ANTHROPIC_MODEL` environment variable, exported in `~/.zshrc` or `~/.bashrc`, sets the default model for future terminal sessions.